**Non-static inner classes and Java structured outputs**

A non-static inner class can't serve as a schema class, the class that describes Claude's structured outputs JSON, in the Claude Java SDK. Responses are deserialized with Jackson Databind (`com.fasterxml.jackson.databind`), and Jackson is unable to instantiate that kind of class. Either move the class to the top level or mark the nested class `static`.

```java
class Catalog {
    static class BookList {   // static nested: allowed
        public List<String> books;
    }
}
```